A ski-resort snow-report bot is being rolled out from a second AWS account. The engineer runs the preparation command from the team's runbook, the terminal prints a line starting with `[ERROR]`, and he stops, unsure whether he broke something.

The command turns on outbound web identity federation, which the Claude Platform on AWS gateway relies on to mint the token it forwards to Anthropic. It is run once per AWS account, so the second account needs it just as the first did:

```bash
aws iam enable-outbound-web-identity-federation
```

A response of `[ERROR] (FeatureEnabled) ... already enabled` is not a failure. It says the setting is already on for that account, and he can move on. To check the state for himself, he runs the companion command, which verifies the setting and retrieves the account's issuer URL:

```bash
aws iam get-outbound-web-identity-federation-info
```